# Worked example: catching a bad routing rule in a Managed Agents prompt

A Claude Cookbook tutorial published April 7, 2026 built a support-ticket triage agent with Managed Agents and the Anthropic Python SDK (`anthropic>=2.0.0`, calls under `client.beta`), with `claude-sonnet-5-5` as its default model. Managed Agents stores the system prompt on the server, and each `agents.update` call creates a new immutable version. Version 2 added a rule: send any ticket that mentions API usage, rate limits, quotas or request volume to `api-platform`.

The tutorial ran the same 20 labelled tickets, five per team, through both versions. Its `triage(version, ticket)` helper opens a session pinned to one version, sends one ticket and returns the parsed JSON verdict. The pin and the scoring look like this:

```python
# inside triage(version, ticket)
session = client.beta.sessions.create(
    agent={"type": "agent", "id": AGENT_ID, "version": version},
    environment_id=ENV_ID,
)

def score(version: int) -> dict:
    hits = defaultdict(lambda: [0, 0])
    for t in tickets:
        pred = triage(version, t)
        hits[t["team"]][1] += 1
        if pred.get("team") == t["team"]:
            hits[t["team"]][0] += 1
    return dict(hits)

v1_scores = score(version=1)
v2_scores = score(version=agent.version)  # agent is now at v2
```

Any team whose correct count fell was flagged as regressed.

| Team | v1 | v2 |
|---|---|---|
| api-platform | 5/5 | 5/5 |
| auth | 5/5 | 5/5 |
| billing | 4/5 | 2/5 |
| dashboard | 5/5 | 5/5 |

Only billing dropped. The product was billed by usage, so billing tickets also discussed API usage, and the rule was broad enough to catch them.

Undoing the change took no deploy. Version 1 was still on the server, so callers only had to pass `"version": 1` again when creating sessions. A rerun of the billing tickets pinned to version 1 scored 4/5, the original result.